**Waiting for proxy detection with a message loop**

To wait for the `onProxyDetectComplete` callback, the Windows Meeting SDK example in the Zoom plugin for Claude runs a loop that processes Windows messages with `PeekMessage` (using `PM_REMOVE`), `TranslateMessage` and `DispatchMessage`, pausing 100 milliseconds between passes:

```cpp
while (!g_proxyDetected) {
    MSG msg;
    while (PeekMessage(&msg, NULL, 0, 0, PM_REMOVE)) {
        TranslateMessage(&msg);
        DispatchMessage(&msg);
    }
    std::this_thread::sleep_for(std::chrono::milliseconds(100));
}
```

The flag `g_proxyDetected` is set by the app's handler class, `MyNetworkHandler`. Before the loop starts, that handler is installed with `networkHelper->RegisterNetworkConnectionHandler(new MyNetworkHandler())`, where `networkHelper` is the `INetworkConnectionHelper*` obtained from `CreateNetworkConnectionHelper(&networkHelper)`.